**Q: Two models of my binder–target complex give a DockQ of 0.55. That's "medium" agreement, isn't it?**

Correct. DockQ (Basu & Wallner, PLoS One 2016, with a later DockQ v2) measures pose agreement between two models of the same complex. Its conventional bands follow the CAPRI classes: ≥ 0.80 is high, ≥ 0.49 is medium and ≥ 0.23 is acceptable. A score of 0.55 clears the 0.49 mark and falls short of 0.80, so it is medium. Anthropic's binder-gauntlet skill lists these classes in its thresholds reference among the conventions for complex re-prediction.